Posting transactions and running the broad work of the Arfiti ERP from Claude falls to one skill in the Arfiti plugin. That work spans customers, vendors and employees, along with banking, payroll, expenses, fixed assets, budgets, projects, tax and period close, and it goes through the ERP's MCP connector. The Claude marketplace listing names this skill arfiti-erp.